The error code `schema_compilation_rate_limit_exceeded` concerns JSON output schemas on Claude Opus 5.6 and Claude Sonnet 5.6. It reports that the organization has consumed its share of the time available for compiling those schemas. The Claude API delivers it with HTTP status 429. Amazon Bedrock and Vertex AI signal the same condition differently, as a 529, so error handling written for one platform should not assume the status code of another.